**Type names in the beta Messages namespace of the Anthropic C# SDK**

The Anthropic C# SDK keeps two parallel sets of types for the Claude Messages API. Calls through `client.Messages.*` use `Anthropic.Models.Messages`, and calls through `client.Beta.Messages.*` use `Anthropic.Models.Beta.Messages`. A reader might expect every type in the second namespace to start with `Beta`, but in version 13.1.0 of the `Anthropic` package the prefix is applied inconsistently.

Several beta types have no prefix: `MessageCreateParams`, `MessageCountTokensParams`, `Speed`, `Display`, `Effort`, and helper unions such as `Tool` and `ContentBlock`. Message and block types do have it. This group includes `BetaUserMessageParam`, `BetaMessage`, `BetaToolUseBlock` and all block param types. Although an unprefixed `ContentBlock` exists, the blocks in a beta response are of type `BetaContentBlock`.

The unprefixed names cause trouble when one file imports both namespaces. A name such as `MessageCreateParams` then has two possible meanings, and the compiler reports the ambiguity as error CS0104. The safest arrangement for a file that makes beta calls is to import the Beta namespace alone.

Some files need types from both sets. In that case the beta namespace is imported normally and the non-beta namespace receives an alias:

```csharp
using Anthropic.Models.Beta.Messages;
using NonBeta = Anthropic.Models.Messages;
```

With these two directives, the bare name `MessageCreateParams` refers to the beta request type, and the non-beta request type is written `NonBeta.MessageCreateParams`. The parameters type must match the client path being called, so the bare name goes to `client.Beta.Messages.Create` and the aliased name goes to `client.Messages.Create`.